Exactly one model is missing from Amazon Bedrock's list for Messages API classifier refusals while appearing on every other platform's list. Classifier refusals are responses that a safety classifier ends with `stop_reason` set to `refusal`. Both hostings of Microsoft Foundry (Azure and Anthropic) include this model, as do Claude Models on Google Cloud, Claude Platform on AWS and Amazon Bedrock (bedrock-runtime). The model in question is Claude Sonnet 5.6.